A recipe generator built in Rust sometimes publishes instructions that end mid-sentence, and its developer also worries about publishing a reply where Claude declined. His workaround checks for a final period and searches the text for apologetic phrases.

The Claude API states why a reply ended. In the beta Rust SDK, `message.stop_reason` is an `Option` that he matches against `anthropic::types::messages::StopReason`. `Some(StopReason::Refusal)` means the model refused, and `message.stop_details` holds the details. `Some(StopReason::MaxTokens)` means the reply was cut off, and the fix is to raise `max_tokens`, the third argument of `MessageCreateParams::new`. In this code, `client` and `params` are his SDK client and request:

```rust
use anthropic::types::messages::StopReason;

let message = client.messages().create(params).await?;
match message.stop_reason {
    Some(StopReason::Refusal) => eprintln!("Refused: {:?}", message.stop_details),
    Some(StopReason::MaxTokens) => eprintln!("Cut off: raise max_tokens"),
    _ => println!("{}", message.text()),
}
```